# Design note: one sandboxed Claude Code environment for the team

**Goal.** Each developer should run Claude Code inside the same isolated environment, with file tools, MCP servers, and hooks restricted along with shell commands.

**Candidates.** A container or VM of our own meets the scope requirement, because it holds the whole Claude Code process. The three options differ in scope and cost:

| Option | Isolates | Docker | Setup effort |
| :- | :- | :- | :- |
| Dev container | Full development environment | Required | Medium |
| Custom container | Full development environment | Required | Medium to high |
| Virtual machine | Full operating system | Not needed | High |

**Decision.** We copy the preconfigured dev container into the repository, which is the recommended starting point for standardizing a sandbox across a team. It also has the lowest setup effort of the three. Every developer needs Docker.

**Optional inner layer.** Isolation approaches stack. Developers may enable Claude Code's built-in sandboxed Bash tool inside the container, which adds OS-level restrictions on commands to the boundary that the container already provides.

**Known limits.** We do not rely on the sandboxed Bash tool as the only barrier, since someone who can pick the commands Claude runs, through a malicious repository for instance, can bypass it. The container has limits of its own that apply to every approach. If a session has network access, data readable by Claude can leak out. If it can write to the project directory, the code in that directory can be changed.